Go and Rust programs can check whether an error sent inside a started Claude API stream (an error event) carries the monthly spend cap code, `enforced_spend_limit_reached`. With the latest SDKs, call `ErrorCode()` in Go or `error_code()` in Rust to get the event's code. Then test the result against the SDK's value for that code, which Rust names `ErrorCode::EnforcedSpendLimitReached` and Go names `anthropic.ErrorCodeEnforcedSpendLimitReached`.